Two nightly jobs at a furniture retailer differ by a single digit. The review summarizer uses Claude Sonnet 4.6, the returns-reason tagger uses Claude Sonnet 4.5, and only the tagger has stopped working on the Claude API.

Claude Sonnet 4.6 is the previous-generation Sonnet and resolves directly to `claude-sonnet-4-6`, so the summarizer's ID needs no fix.

Claude Sonnet 4.5 (`claude-sonnet-4-5-20250929`) was retired on Nov 30, 2026 on Anthropic-operated platforms. That date applies to the Claude API, Claude Platform on AWS, Claude Models on Google Cloud (Anthropic managed) and Microsoft Foundry. Amazon Bedrock's `bedrock-runtime` still serves the model, and Claude Models on Google Cloud (Google managed) sets its own schedule.

The suggested replacement for the tagger is Claude Sonnet 5.6, model ID `claude-sonnet-5-6`.